Recipe-testing projects accumulate at a meal-kit company, and a developer's pruning tool logs every 503 as "server busy." She wants to single out the failures in which the removal never happened.

The Compliance API marks that case with an error code. Check `error.details.error_code` for `deletion_not_run`, on a 503 of type `overloaded_error`:

```json
{
  "error": {
    "type": "overloaded_error",
    "message": "The delete was not run, and nothing was deleted.",
    "details": { "error_code": "deletion_not_run" }
  }
}
```

Two calls return it when they could not run: `DELETE /v1/compliance/apps/projects/{project_id}` on a project in the new projects experience, and `DELETE /v1/compliance/apps/chats/files/{claude_file_id}` on one of that project's files. Match the code rather than the message, which might be reworded. "Nothing was deleted" describes this request only; an earlier one for the same project might have removed some sessions. The `x-should-retry` header says whether to try again.